Most federation rules written with Anthropic's Terraform provider can leave two settings alone. If your workloads don't mint identity tokens with a custom audience, skip `audience`. If the rule doesn't have to reach every workspace in your Claude API organization, name its workspace with `workspace_id`. Only a rule that truly must apply organization-wide, across all workspaces, calls for `applies_to_all_workspaces`.